# Design note: standardizing our on-call handoff with Claude Cowork

**Goal.** Every engineer in the rotation should leave the same kind of brief, even at the end of a tiring week.

**Base skill.** We start from `/standup` in Claude Cowork's Engineering plugin, which generates a standup update from recent activity. The plugin also ships `/incident-response`, a workflow for triage, communication and postmortem writing. The handoff builds on `/standup`.

**Customization.** A plugin skill is only a starting point. Cowork lets us adapt it to our own practices, or save finished work as a new skill. After one engineer produces a handoff we like, they send:

```
Make what we've done in this task so far into a skill, or edit the /standup skill with my feedback.
```

**Persistent context.** We create a Cowork project from the on-call folder, which keeps the handoff template, channel list and severity definitions attached from one rotation to the next.

**Timing.** Handoff falls at the same hour each week, so it becomes a scheduled task. Scheduling is done by typing `/schedule` in the prompt or by opening Scheduled in the Cowork sidebar:

```
/schedule Every Monday at 9am, run /standup over the prior 7 days of pages, #support-escalations, and prod deploys, write the handoff to Platform/Oncall/<week>.md, and post it to #oncall.
```

**Distribution.** Once customized, `/standup` holds our channel list, status labels and handoff template. We share it with all teammates on the rotation so that their briefs match.